# Five mistakes in Security posture comparison jobs

Jobs that compare stored Activity Feed attestation activities with the Claude Compliance API's Security posture endpoint can go wrong in these ways.

**1. Granting one scope of two.** `read:compliance_org_data` covers the endpoint and `read:compliance_activities` covers the Activity Feed. The Compliance Access Key needs both, or `read:org_audit` in their place, and it must cover the organization.

**2. Joining fields by name.** Both sources have an `organization_id`, but the activity's version carries the `org_` prefix. The response's value equals the activity's `organization_uuid`. Controls join on `controls[].id` and `control`.

**3. Comparing timestamps as text.** Where the response shows an attestation, `attestation.attested_at` is the same time as the `created_at` of the newest `attested`, `changed`, or `renewed` activity. Parse both values before testing them.

**4. Reading absence as success.** A stored activity whose control has no entry in the response leaves nothing to compare. Report the control as not in the response, never as Passed (`passed`). Likewise, skip entries whose `status` is `descriptive`, `not_applicable`, or `not_evaluated`; a `not_evaluated` run does not count for that control.

**5. Escalating every newer activity.** Suppose an attestation is present and the newest stored activity (`attested`, `changed`, `renewed`, or `cleared`) is newer than its `attested_at`. If another activity has almost the same time, the result is Expected, since changes made almost together can be stored in either order. Without such a second activity, the verdict is Look into and the action is to contact Anthropic support, once. The same action applies when the times are equal and `state` is `in_force` but the response's `status` does not pair with the activity's value.